A game studio's tools programmer, Tomasz, has a list of doubts before building his first Claude Code extension: which folders to make, what to call files, how to describe the package, and how its pieces get found. He wonders whether one guide handles all of them.

The plugin-structure skill in the plugin-dev toolkit (repository anthropics/claude-plugins-official) covers six areas that match his list:

- plugin directory structure and organization
- configuration of `plugin.json`, the plugin manifest
- organization of components, meaning commands, agents, skills and hooks
- auto-discovery mechanisms
- portable path references with `${CLAUDE_PLUGIN_ROOT}`
- file naming conventions

His folder question falls under directory structure, his naming question under file naming conventions, his description question under `plugin.json`, and his question about how pieces get found under auto-discovery.